Sofia administers a shared repository and has moved its `.claude/` setup into a Claude Code plugin. One test session with `--plugin-dir` went well, and she is about to wipe the old files so that skills stop appearing under two names and hooks stop running twice.

That flag loads a plugin for a single session, so the cleanup should wait until the plugin loads without `--plugin-dir`. At that point Sofia deletes the skill, agent and command files in `.claude/` that she copied, along with the `hooks` object in the settings file. She keeps any agent files in `.claude/agents/` that set `permissionMode`, `hooks`, `mcpServers` or `initialPrompt`, because plugin agents ignore those fields.

One condition cancels the cleanup entirely. If she also works where a repository plugin doesn't load, such as a `claude -p` run in a CI checkout that was never trusted, the originals stay.